When a wind turbine maintenance planner meets a tricky repair schedule, Claude checks with another model. That worked until the developer let vibration analyses run in the background. Now the Messages API answers with a 400 `invalid_request_error` containing `cannot be used as an advisor in a request that uses async tools`.

The other model is the advisor tool's `model`. Once a request uses async tools (it has the wait tool, a result with `status: "running"`, or a late result), the advisor model must support async tools as well.

Either set the advisor tool's `model` to an advisor model that supports them, or remove the advisor tool from `tools`. Neither edit is risk-free: if `messages` have thinking blocks, either one can fail the prefix check. Removing the tool also has conditions of its own, so check the advisor tool's rules for multi-turn conversations first.